Building context at the beginning of a project makes Claude dramatically more effective in the later stages, according to a session at Code w/ Claude 2026. The case behind that claim is a 1999 Visual Basic 6 multiplayer online role-playing game that one person revived by having Claude explore the original before porting it. The session that presents this lesson on front-loaded context-building is called "Era Online: Resurrecting a 1999 MMORPG with Claude Code".